Consider a script that pulls project IDs from the Analytics API and then sends both `GET` and `POST` requests to the beta project tag endpoints of a Claude Enterprise organization. Its Enterprise Admin API key needs three scopes. Fetching IDs from the Analytics API takes `read:analytics`, the `POST` requests take `write:project_tags`, and the `GET` requests take `read:project_tags`. Ask for all three at creation time, since an existing Admin API key can't gain a scope.